**Q: Hi! Anthropic flagged a message for our organization to look at, and I'd like to see what was actually asked and answered. How do I get at it, and is there anything special I need to send?**

Use Get Review Item in the Claude Platform's beta Compliance API. A review item is a message that Anthropic flagged for your organization to review, and the endpoint returns it including both its request and its response.

```
GET /v1/compliance/review/items/{item_id}
```

One header is conditional. If the message was recorded with a user profile, send that profile's ID in the `anthropic-user-profile-id` header of your request.